Consult rate measurement is the first check for anyone using the Claude advisor tool (beta): count how often the executor, the model running the loop, calls its advisor on your own tasks. If it rarely does, add a system prompt that asks for consultations and measure a second time. The second measurement matters because such a prompt may not help. On 20 SWE-bench Pro problems, Anthropic's suggested prompt made no clear difference for Claude Sonnet 5.5.